Where do the articles go when Claude has to answer from a knowledge base? Anthropic's IT support example of retrieval places them directly in the user message. That single prompt first assigns Claude its support role, then carries the password reset and VPN entries, and then defines the format for replies. The entries are enclosed in `<kb>` tags, which mark where the knowledge base starts and ends, and the words "Here are entries from your knowledge base:" announce them.